**Continuing a task from a summary**

To resume work after Claude has summarized an agent's conversation, drop all the old messages and keep just two. The first has the assistant role and carries the returned block exactly as received. The second is the next user message for Claude. In Python, with `summary` as the response to the summary request:

```python
history = [
    {"role": "assistant", "content": summary.content},
    {"role": "user", "content": "Keep going with the task."},
]
```

This swap completes server-side compaction, a Claude API beta feature. Continue sending `compact-2026-09-04` as the beta header on each request that follows.